**`reach` and `marketplace_id` on a Claude Enterprise plugin**

`reach` on a plugin object in the Claude Enterprise Plugins API takes the value `contained`, `privileged`, `remote`, or `null`. It describes the served version, the one members receive, so it says nothing about a newer version that is not served. `marketplace_id`, prefixed `marketplace_`, identifies where the plugin is held, which is either one of the organization's marketplaces or a member's personal marketplace.